To predict where Claude may be constrained when reading charts, tables, or pictures in a document, a developer can look at the known limitations and considerations for Claude's vision tasks. They carry over because pages are treated as images and vision does the underlying work. The feature that inherits these vision constraints is Claude's PDF support.